**One switch flipped, one forgotten**

On upgrade morning, the admin of a legal-contract summarizer enables a single new permission in the Claude Console and asks a longtime law firm to approve again. The request is refused with `invalid_scope` before the firm sees anything.

The firm pays for its Claude usage through Linked billing, a beta feature of Claude Platform OAuth, and it originally approved only the deprecated scope `org:billing_attribution`. Giving it tokens of its own means asking for `billing:attribution offline_access`, and the OAuth app needs both enabled on its **Permissions** tab: `billing:attribution`, found under **Billing**, and **Offline access**. `auth.claude.com` refuses a pushed authorization request that names a scope the app lacks.

The admin turns on the second setting, checks that the app has a default workspace, and retries. The same error can appear for a few minutes after a scope change; in that case, wait and send the request again.